Enforcing the code of conduct, handling incidents and looking after community health in the Model Context Protocol (MCP) project fall to a role that carries moderation rights on community platforms. Holding Member status is necessary but not sufficient, because the person must also be appointed. The role runs as a parallel track on the ladder of SEP-2148, created on 2026-01-15, where it is named Community Moderator.